The Rust SDK's feature set at its public beta launch on December 16, 2026 covered six areas of calling the Claude API: typed requests and responses, streaming, structured outputs, retries, pagination, and OpenTelemetry tracing. For authentication, it accepted any of three credentials. These were an API key, Workload Identity Federation, and a profile from the `ant` CLI.